**Connectors API (beta): readable data and logged decisions**

The Connectors API, part of the Admin API and in beta for Claude Enterprise organizations, opened to Compliance Access Keys on December 9, 2026. A key with the `read:compliance_org_data` scope could read the organization's connectors and connector requests. Decisions made with Enterprise Admin API keys, namely approvals, denials, and blocks, are recorded in the Activity Feed.